**Q: I patched one place where my harness rewrote the system prompt. How do I confirm that this specific patch worked?**

Check the pair diff. For preserved thinking on Claude API models such as Claude Fable 5.1, edits to already-sent content invalidate later `thinking` blocks. The `prefix_diff.py` script compares the first-break pair, meaning the requests where a conversation first breaks, and prints one attribution line per edit.

Before your patch, the output might have included:

```
system[0] changed at char 78
```

Run the diff again with the patch in place. The fix is correct when that particular line is gone from the first-break pair. Other lines may still appear, since they belong to other edits that need separate fixes.